A marketing manager at a furniture retailer buys search ads on Google, social ads on Meta and short-video ads on TikTok, and she is about to add LinkedIn for a trade line. She already works in Claude and wants her ad platforms available there too.

Ads by Markifact is a plugin for Claude that covers this. It is made by Markifact and listed in the Claude marketplace. The plugin brings Google Ads, Meta Ads, TikTok Ads, LinkedIn Ads, Microsoft Ads and 50+ platforms into Claude, so the three she uses now and the one she plans to add are all among the platforms named. To get it, she opens the Ads by Markifact page in the marketplace and uses the "Add to Claude" link, which opens in a new tab.